An interior-design app limits what each room-makeover session on Claude Managed Agents may spend. Its developer wants to show a "top up to continue" banner at the moment the limit halts the work, and currently inspects every pause to guess which ones involve money.

A dedicated webhook type exists for this: `session.budget_reached`. It fires when the session reached its budget and paused, at most once for each budget value. Subscribe to it in Console under Manage -> Webhooks before you need it, since events emitted earlier are not backfilled.

```python
# Python SDK; event comes from client.beta.webhooks.unwrap()
data = event.data
if data.type == "session.budget_reached":
    session = client.beta.sessions.retrieve(data.session_id)
    show_top_up_banner(session)  # your own function
```

An endpoint can still receive the same event more than once, so dedupe on `event.id`, which stays unchanged across retries.